**Q: Planning to import roughly 600 hostname rules into a single Claude Tag Bundle, one domain entry each. Any ceiling I should know about?**

Yes, and that plan exceeds it. With the Claude Tag API (beta, Claude Enterprise organizations only), you can add domain entries until the Bundle holds 500. After that, a `POST /domains` request to add another returns `400` with the error code `domain_limit_exceeded`.

The count includes entries that people added, so the room for your import is 500 minus whatever the Bundle already holds. Before starting, call `GET /domains` under `https://api.anthropic.com/v1/organizations/claude_tag/bundles/{bundle_id}` and count across all pages, since it returns a paginated list. A separate limit applies within each entry: every list in `match` holds 1–100 items.